Microsoft Purview sensitivity labels (MIP labels) can drive upload decisions in Inference hooks for Claude Enterprise. Through file checks, a beta capability for organizations with **Check files** on, the AI security server allows or denies an uploaded file according to its labels. **Send file content**, the setting an Owner turns on to give the server the whole file, isn't needed for this. One caution applies: file checks don't cover every upload.